**When a user still sees a permission prompt despite automatic approval**

A permission prompt can still reach the user when Claude Code is approving actions automatically: it eventually appears if Claude keeps insisting on actions that are blocked again and again. Short of that, a block steers Claude toward another approach, and anything the reviewing classifier judges safe goes ahead without asking. Anthropic built this sequence into auto mode, which supported Claude Sonnet 4.6 and Opus 4.6 at its March 24, 2026 launch.